A line of JSON sent over Bluetooth LE may arrive in more than one packet, so firmware talking to the Claude desktop apps should buffer received bytes until a `\n` appears and parse at that point. Outgoing data needs no special framing from the device: notifications split at the MTU boundary and the desktop stitches multi-packet lines back together. This newline-terminated format, with one UTF-8 JSON object on each line, is used for every message in the Hardware Buddy BLE Protocol.